After months of running a quoting app on the Messages API, a solar panel installer's developer gets a new request. The app reaches a private Model Context Protocol (MCP) server of equipment specifications through an MCP tunnel, the feature that gives Claude a path to a server inside a private network. Now the design staff want the same specifications in claude.ai, and the developer estimates zero work because a tunnel already exists.

The estimate is wrong. Using one server in both Claude Platform and Claude Enterprise requires getting access and setting up a tunnel for each product. The existing tunnel belongs to Claude Platform, where MCP tunnels are in research preview.

For the designers, two steps remain. The company asks its Anthropic account team for access in Claude Enterprise, where MCP tunnels are available, and then sets up a second tunnel for that product.